Real-time application is the detail attached to the zero data retention eligibility of one Claude Messages API beta feature. When old tool results are cleared from a conversation, the change is made in real time, and the same is true when thinking blocks are cleared. These operations are named tool use clearing and thinking clearing, and together they make up the context edits of context editing. Its zero data retention eligibility carries restrictions for Covered Models.